Michael Moore, Anthropic's Cybersecurity Lead, argued on December 18, 2026 that few organizations can shorten patch timelines by asking people to work faster, so the process has to change. He recommends that every asset and repository get an owner, so findings route automatically. Vulnerabilities should be ranked by exploitation and reachability in the team's own environment, using inputs like EPSS and SSVC rather than CVSS score alone. Certain classes of change, such as OS updates, security fixes to dependencies, and base image rebuilds, should be pre-approved and shipped without slow processes like change boards.